**No automatic fallback when a resumed turn is refused**

An application continues a paused turn, Claude refuses, and no fallback model steps in although `fallbacks` is set. That is expected on the Claude API when server-side fallback is combined with the Resumable Messages beta (`resumption-2026-10-08`). The standard recovery is to begin the turn anew. One alternative may exist for a turn whose pause was `pause_turn`: a retry on another model. The rule behind this behavior is that server-side fallback doesn't act on a resuming request.